Falco is a tool that works on VCL, the code written and linted in Fastly development. It does four jobs: linting, testing, simulation and formatting. The Fastly Agent Toolkit, a plugin made by Fastly and listed in the Claude plugin marketplace, devotes one of its six skills for coding agents to Falco.